**Adjusting `thinking` before a retry breaks the credit**

It can be tempting to tweak a refused Claude request before retrying it, for instance by changing `thinking`, switching `tool_choice`, editing a message or adding a beta. Any of those edits makes the retry differ from the request that produced the token, and the API responds with `fallback_credit_token: request body (including render-shaping fields such as tool_choice/thinking) does not match the original refused request`. This is the match check of the fallback credit beta (`fallback-credit-2026-07-01`). Undoing the edit satisfies it, and sending no token avoids it.